**Q: Which credential goes in which header when Claude Code asks my gateway for its model list?**

On Claude Code v2.1.248 or later, the model discovery request to `/v1/models` fills its two credential headers like this:

- `Authorization` holds `ANTHROPIC_AUTH_TOKEN` as a bearer token. Without that variable, it holds the `apiKeyHelper` value as a bearer token.
- `x-api-key` holds the API key that Claude Code resolved, for instance `ANTHROPIC_API_KEY`.

If the helper's value is the only credential available, your gateway receives that same value in both headers. Company sign-in works differently: `Authorization` carries the sign-in's token instead, and `x-api-key` is left out. A header whose value doesn't resolve is omitted from the request.